# How to build a deck from a template with the `pptx` skill's scripts

Anthropic's `pptx` skill, in the anthropics/skills repository, handles template work by editing XML directly, because a `.pptx` file is a ZIP archive of XML files. A fresh deck would instead come from a `pptxgenjs` script. Script paths below are relative to the skill's directory.

**1. Look at the template.** Make a labeled grid of every slide so you can pick layouts:

```
python scripts/thumbnail.py deck.pptx [prefix]
```

Give it your own `prefix`. Left at the default, `thumbnails`, it overwrites the grids of any other deck done in that directory. The script handles `.pptx` only.

**2. Unpack the file** into a folder such as `unpacked/`.

**3. Duplicate what you need.** `add_slide.py` copies a slide, or a `slideLayoutN.xml`, and does all the package bookkeeping:

```
scripts/add_slide.py unpacked/ slide2.xml [--after slideN.xml]
```

It can also work on a `.pptx` directly when given `-o out.pptx`.

**4. Edit the content** in `ppt/slides/slideN.xml`.

**5. Clean up, but only once `<p:sldIdLst>` is final.** Running `scripts/clean.py unpacked/` deletes slides, media and rels that nothing references any longer.

**6. Zip the folder and validate it against the template:**

```
scripts/office/validate.py deck.pptx [--original src.pptx]
```

The validator checks schema, relationships, content types, charts and slides, and each failure it reports names its fix. For any template-derived deck, pass `--original` with the template: the schema checks are then baselined against it, so XSD errors the template already had are not read as yours.